When a Managed Agents session is no longer wanted, a PHP application can remove it with a single call that passes the session ID. Session IDs look like `sesn_abc123` and are available as `$session->id` on the object that `$client->beta->sessions->create()` returns. The Claude PHP SDK exposes the removal as the `delete` method on `$client->beta->sessions`, in its beta namespace.

```php
$sessionId = $session->id;
$client->beta->sessions->delete($sessionId);
```